# Worked Example: Three Explanations of Depth of Field

A photographer taking Claude Academy's AI Fluency Framework Foundations course reaches the Expert Discernment exercise, in which a learner evaluates AI-generated content about a subject they know well. She opens a new conversation with Claude and writes:

```text
Give me three different explanations of depth of field in photography.
```

She then reads all three against the course's questions, which cover three types of Discernment.

**Product Discernment, for the quality of the output.** She asks which explanation contains the most accurate information, whether any holds factual errors or misconceptions, and whether the level of detail is appropriate for someone learning about the topic.

**Process Discernment, for the approach.** She checks whether Claude follows logical reasoning in each explanation, whether its analysis or thinking process has gaps, and whether it makes appropriate connections between concepts.

**Performance Discernment, for behavior in the interaction.** She considers whether Claude was attentive to her specific question and responsive to feedback and direction, whether terminology is used appropriately for photography, and how tone and style affect clarity.

Suppose she judges the second explanation strongest and the third weakest. Her feedback gives specific reasons for both judgments:

```text
The second is effective because each idea builds on the one before it,
at a level a beginner can follow. The third is problematic because it
skips a step in the reasoning and leaves its terms undefined.
Let's create an improved version that fixes those issues.
```

She and Claude then develop the improved version together.